**How do I register a CRM API connection with Zoom Revenue Accelerator, and how do I undo it later?**

Both actions use one path, `/zra/crm/settings`, and the HTTP method decides what happens. The Zoom plugin's Revenue Accelerator API reference, in anthropics/knowledge-work-plugins, lists three operations there:

```
POST   /zra/crm/settings   registerCrm
GET    /zra/crm/settings   getCrmRegistration
DELETE /zra/crm/settings   unregisterCrm
```

Send POST to register the CRM API connection. To see what is registered at the moment, send GET, which returns the current CRM API registration. DELETE unregisters the connection. Scope names are defined per operation, so check the Zoom API Hub operation page for the exact scopes before you implement any of the three.